The `status` field that Claude's Admin API reports for an API key reflects what was done to the key in the Claude Console. After **Disable**, the value is `"inactive"`. After **Re-enable**, it is `"active"`. Deleting a key doesn't remove it from the List API Keys endpoint's results, where it continues to appear with `status: "archived"`.